**Taking a view in earnings-preview-single**

The earnings-preview-single skill in the S&P Global plugin (Anthropic's financial-services repository) tells Claude to take a view, on the grounds that its report is an earnings preview and not a summary. Claude is to state what it expects, what matters and why, and to be opinionated while backing the opinion with data. The skill also asks for specific numbers. Its example prefers "$52.4B revenue, up 5.2% y/y" over the vague phrase "strong revenue growth."